**Models get better all the time. Won't a course on AI limitations be out of date almost as soon as I finish it?**

Claude Academy's AI Capabilities and Limitations course takes the position that its material is durable, and it gives a reason. It is organized around four core properties of generative AI: Next Token Prediction, knowledge, working memory, and steerability. According to the course, those properties stay stable even as models improve.

You are right that something changes. As models advance, the boundaries shift. The properties themselves remain the same, though, so a mental model built on them still applies after the boundaries have moved.